A trailing `/` in a `git.allowed_push_refs` entry turns it into a rule for every branch beneath that path on a self-hosted Claude Managed Agents server. Consider this setting:

```yaml
git:
  allowed_hostnames:
    - github.com
  allowed_push_refs:
    - refs/heads/agent/
```

An agent may push to `agent/fix-tests`, since that branch falls under `refs/heads/agent/`, while `main` is not permitted. Agents can also force push to the covered branches, which only the Git host can block. Omitting `allowed_push_refs` altogether makes the agents' access read-only.